# How Scheduled Tasks Work in Claude Desktop on Third-Party (3P)

A scheduled task is a saved prompt paired with a schedule, such as every weekday at 8:00 AM. Users of Claude Desktop on third-party (3P) create one on the **Scheduled** page in either the Claude tab or the Code tab. At each scheduled time the app opens a new session and runs the prompt, whether or not the user is present.

**Timing.** A recurring task can start as much as ten minutes after its scheduled time. Turning on **Run at the exact time** for the task, on the Claude tab's **Scheduled** page, removes that delay.

**Location.** Runs happen locally, so the device must be awake with Claude Desktop open. The exception is a deployment that runs every session on a server and none on the device; there the server keeps and runs the tasks, and the rules below don't describe them. Two toggles under **Settings > Desktop app** help a local device stay ready. **Keep computer awake** prevents idle sleep while the app is open, although closing a laptop's lid still puts it to sleep. **Run on startup** opens the app when the user logs in to the device.

**Missed times.** After the device wakes or the app opens, a task that missed its time runs once. If several times were missed, only the latest runs, and **History** shows the earlier ones as a single **Skipped** entry. For a recurring task, a missed time more than seven days old is neither run nor listed.

**Interruptions.** From version 19.39161.0, a run cut off by a quit or an update within the last 24 hours can continue at the next app start with nobody at the device. Tasks started in the Claude tab and local Code sessions can do the same. Clicking **Stop** in one before quitting prevents it from continuing.